Confirmation in chat and approval in the Scalable App on the user's phone are the two steps a user takes for each order prepared through Claude for a Scalable account. Before those steps, a supported buy or sell order is set up with a complete preview and with the acknowledgements that are required. This order flow belongs to the Scalable Capital plugin, which is listed in the Claude marketplace on claude.com.